`mcpServers` in the egress policy of the Claude Enterprise MCP tunnel Helm chart must list all of your own MCP servers, even those in the release's namespace. The policy has a default rule that allows pods in that namespace, and the first entry you add ends it. An entry names a server by labels and namespace or by CIDR, plus a port:

```yaml
mcpServers:
  - {labels: {app: docs-mcp}, namespace: docs, port: 8080}
  - {cidr: 10.0.12.7/32, port: 9000}
```